**Q: My terminal handles kitty graphics protocol images with Unicode placeholders, but Claude Code still shows a mod's picture as dimmed text. Can I override that?**

Yes. If your terminal draws kitty graphics protocol images with Unicode placeholders and a mod's `Image` element appears only as its dimmed `alt` text, set the environment variable `CLAUDE_CODE_FORCE_TERMINAL_IMAGES` to `1`.

There are four setups where you shouldn't set it:

* inside GNU screen
* inside tmux older than 3.3
* in a tmux popup
* with tmux's `allow-passthrough` option off

In those setups the variable makes things worse. You still get no picture, and a box replaces the `alt` text that would otherwise have described it.